An astronomy club's stargazing planner, powered by Claude, is graded on a criterion keyed `lists_objects_above_horizon_tonight`. In the eval report's legend the name trails off into an ellipsis, and the developer is about to rename the key in every score record.

No renaming is needed. In the hillclimb report's `state.json` (schema `hillclimb/v2`), a metric's `id` is the required key used in `scores{}`, and it doubles as the display name only when the optional `label` is absent. Adding a `label` changes what readers see and leaves the key alone:

```json
{
  "id": "lists_objects_above_horizon_tonight",
  "label": "Visible now",
  "kind": "binary"
}
```

The legend has limited width and truncates with an ellipsis, so a label should be 14 characters or fewer. "Visible now" is 11.